A team building a contract-summary service on Claude Managed Agents has been writing instructions like "think harder about this" into its agent's prompts, hoping to steer how much work the model puts into a task. They would prefer a real setting that lives with the agent's definition.

Since July 22, 2026, Claude Managed Agents has offered one. An agent's model configuration accepts an `effort` level, and the team sets it at the moment they create the agent. Placement matters: the `effort` field goes inside the `model` object of the agent-creation request, because it is part of the model configuration. With the level recorded there, the team has an explicit, reviewable value in the agent's setup and can stop relying on prompt wording for this purpose.